**Startup checks versus the DNS checks in the release archive**

Startup checks are the connection tests that a self-hosted Claude Managed Agents sandbox on Kubernetes runs against addresses that should be blocked. They have a blind spot: access to cluster DNS that a network policy grants can go unnoticed. A pass is therefore not proof of isolation from cluster DNS. The release archive's documentation contains separate DNS checks, which you run yourself at two points: at installation, and again whenever your network policies change.